**`because of custom retention settings` versus `because of its settings`**

These two phrases are the possible continuations of the Claude API's 401 message `CORS requests are not allowed for this Organization`, which appears when a setting blocks direct browser requests. `because of custom retention settings` is reserved for data retention arrangements, zero data retention (ZDR) being one example. `because of its settings` covers any other organization or workspace setting with the same blocking effect. In both cases the request has to come from your back end rather than the browser.